Among the tools of the Pine Labs One connector, which links Claude to a merchant's authenticated Pine Labs account, seven have names that refer to merchant, store, terminal and support data:

- `getMerchantOverview`
- `getStoreList`
- `getStoreDetails`
- `getStorePerformance`
- `getPosTerminals`
- `getIssueCategories`
- `getTicketStatus`

These fit the connector's description, under which merchants can view their profile, stores, POS terminals and service-ticket status.